**Does removing an AWS role cut off access instantly?**

*We're done with an IAM role that Claude Tag was using. How do I disconnect it, and is everything dead the moment I click?*

On the **Federated agent access** page, find the role's row in the **Cloud roles** table, click **Remove**, and confirm with **Remove role**. The connection is removed from its access bundle, and Claude stops using the role within about a minute, in existing threads as well as new ones.

AWS still honors credentials from an earlier sign-in until they expire, within 1 hour. To end them sooner, wait about a minute after the removal and then use the role's **Revoke active sessions** option in IAM, which affects everyone who uses that role.